# How to address a message to a specific Claude Code session

Cross-session messaging in Claude Code passes text from one of your sessions to another. It needs v2.1.224 or later on macOS and Linux (WSL 2 included) or v2.1.234 or later on native Windows.

**1. Describe the target in plain language.** Tell Claude what the other session should know or do. This is a prompt you type, not the message itself:

```text
Explain what we just did to the session working on the payments API
```

Claude composes the real message, so its wording differs from one time to the next.

**2. Or name the target with a mention (v2.1.232 or later).** Type `@` and the first letters of the session's name, then pick it from the typeahead, the suggestion list that appears as you type:

```text
Let @api-worker know the schema migration finished
```

Claude Code tells Claude which session the mention refers to, so no listing step is needed before sending.

**3. List remote sessions first.** The typeahead shows your other live sessions on this machine. Cloud and Remote Control sessions join the list only after Claude has listed or messaged your sessions beyond this machine, so ask for a listing before you look for one.

**4. Quote unusual names.** A name containing a space, or any character other than letters, digits, hyphens and underscores, goes in double quotes, as in `@"release notes"`. Choosing from the typeahead adds the quotes automatically.

**5. Skip the picker if you prefer.** A hand-typed mention also works. Should several live sessions answer to that name, Claude asks which one you intend before it sends anything.